"Who owns each next step with the date they committed to" is the accountability clause in the suggested decision-log prompt for Claude Cowork. It requires Claude to attach both a person and a date to every next step it extracts from a thread or email chain. That requirement turns vague agreement into accountable line items that someone can follow up on later.